**Q: Odd one here. My remote MCP server showed `"connected"` when my Agent SDK session began, and a later status check says `"pending"`. I haven't touched the config. Did I break something?**

Nothing on your side has to change for that to happen. In the Claude Agent SDK, the status of a remote MCP (Model Context Protocol) server can change after it reports `"connected"`. Claude Code moves the server back to `"pending"` while it reconnects. A later call to `mcpServerStatus()` in TypeScript, or `ClaudeSDKClient.get_mcp_status()` in Python, can therefore report `"pending"` for a server that you saw connected earlier. If five reconnection attempts fail, the status becomes `"failed"`, or `"needs-auth"` when the server needs authorizing again.